**Q: If one plugin in my Claude Tag Bundle update is rejected, do the others get saved? And are existing plugins revalidated?**

No to both. Update Bundle Plugins in the Claude Tag API (beta, Claude Enterprise only) checks only added plugins, which are those the Bundle doesn't already hold. Plugins you keep aren't checked against the conditions for adding.

If the API refuses any added plugin, it stores nothing from the request. A plugin that fails a condition produces `400` with `plugin_not_available`, so three additions with one failure leave the Bundle unchanged. Fix or drop the failing ID and send again. Separately, organizations with restricted changes might be unable to add any plugin at all.